**What roles can someone have in a Claude Platform workspace, and does a person get the same role everywhere?**

A member's role can differ from one workspace to another, so the same person might administer one workspace and only use the playground in another. There are five roles:

- **Workspace User** can use the playground and nothing else.
- **Workspace Limited Developer** can create and manage API keys and use the API, with some limits in the Claude Console.
- **Workspace Developer** can create and manage API keys and use the API.
- **Workspace Admin** manages the workspace's settings and members.
- **Workspace Billing** can view the workspace's billing information.

Someone who needs to create API keys therefore needs more than the Workspace User role.